**Q: Can I put both `cwd` and `repo` in a Claude Code deep link, so that `repo` acts as a fallback when the path is missing on someone's machine?**

That fallback doesn't exist. `cwd` (an absolute path) and `repo` (a GitHub `owner/name` slug) are two ways of setting the working directory in a `claude-cli://open` link. When a link passes both, `cwd` takes precedence and `repo` is ignored, and that holds even if the `cwd` path does not exist. In this link, `acme/payments` is never used:

```text
claude-cli://open?cwd=/workspace/payments&repo=acme/payments
```

Pick one parameter. `cwd` fits when everyone who clicks has the project at the same absolute path, and `repo` fits when people clone to different locations.